**Condensing a store without editing it in place**

Deleting entries one by one is not the only way to shrink a crowded Claude Managed Agents memory store (beta) ahead of its 10,000-memory limit. Scattered content can also be consolidated into a second store while the first stays exactly as it was. The mechanism is a dreaming session. Because the condensed result lives in a new output store, sessions have to be pointed at that store, and the original is then archived or deleted.